**When I measure my third Claude API cost tweak, do I still compare it with the original baseline?**

Only the first change is compared with the baseline. Every later one is compared with the previous configuration you kept. If caching was kept and a shorter output format was reverted, your third change is measured against the caching configuration.

Ship each lever, meaning each single cost-saving change, as its own diff. That keeps a revert clean and lets you attribute an effect to the change that caused it. Once the diff is applied, re-run the eval that covers the class of traffic it affects, then read pass rate and cost per task side by side. Neither number should be read without the other.